Some applications send Claude a large body of context and then need to draw on it again and again across later requests. For that pattern, the Claude Platform offers a way to keep the frequently used context cached from one API call to the next, which lowers what long prompts cost and how long they take to answer. Anthropic calls this feature prompt caching.